Halfway through the month, the finance lead at a regional bike retailer, Hannah, notices that the Reddit campaign has used less of its money than planned. She wants to know how the ads are delivering and whether extra dollars would still pay off, but nobody has approved a change to the budget.

That question belongs to reddit-ads-budget-pacing, a skill in the Reddit Ads Optimizer – Automations.app plugin listed in the Claude marketplace. The listing states its purpose in one line: "Review Reddit Ads delivery and marginal efficiency without changing spend."

Delivery is the first thing Hannah is asking about, and marginal efficiency is the second. The condition at the end of the line fits her situation, because the review happens without changing spend. The skill is one of the plugin's nine read-only skills, and she gets access to it by adding the plugin to Claude.